**How to port a file-mounting routine between Claude Managed Agents SDKs**

Suppose a Python service mounts a small project into Claude Managed Agents sessions (beta, header `managed-agents-2026-04-01`), and your team is rewriting it in Go, C#, Java or PHP. The Python version passes this list as `resources` when it creates a session:

```python
resources = [
    {"type": "file", "file_id": "file_abc123", "mount_path": "/src/lib/parser.rs"},
    {"type": "file", "file_id": "file_def456", "mount_path": "/config/app.yaml"},
    {"type": "file", "file_id": "file_ghi789", "mount_path": "/README.md"},
]
```

1. Rename the path field, which sets a file's location in the sandbox. Python's `mount_path` becomes `MountPath` in Go and C#, and `mountPath` in Java and PHP.
2. Rename its neighbors. The array is `Resources` in Go and C#. The `file_id` field is `FileID` in Go and C#, `fileId` in Java, and `fileID` in PHP.
3. Keep the leading slash on each path value. Mount paths should be absolute, so `/config/app.yaml` is the right form and `config/app.yaml` is not.
4. Skip any code for making directories. Mounting at `/src/lib/parser.rs` creates `src` and `lib` automatically, under the session's uploads directory, `/mnt/session/uploads/`.
5. Leave out checks on file extensions unless your own application wants them. This list mixes Rust source, a YAML data file and a Markdown document, and the agent can work with any file type. Other source code (`.py`, `.js`, `.ts`, `.go`), other data formats (`.csv`, `.json`, `.xml`), `.txt` documents, archives and binary files are all covered too.

The IDs in the list come from Files API uploads. If the new service targets Amazon Bedrock, note that sessions there get files without the Files API.